When a codebase is new to you, two questions come up early: how is it laid out, and where does a given piece of logic live? Both can go to Claude Code in plain language. For the layout, send `give me an overview of this codebase: architecture, key directories, and how the pieces connect`. For a specific behavior, ask something like `where do we validate uploaded file types?`. The Claude Code prompt library lists these under the titles "Get oriented in a new repository" and "Find where something happens".